**Reading what was said in one remote session**

To see the prompts a user sent in a single remote session, how the assistant answered, and which tools were called with what results, use the Compliance API operation called Retrieve remote session messages. You need the session's `cse_...` identifier, which goes into the URL path as `claude_remote_session_id`. Do not expect images or the assistant's thinking blocks in the response, because the transcript omits both. The request is a `GET` to `/v1/compliance/apps/sessions/remote/{claude_remote_session_id}/messages`.